**Recipe: summarize a user profile's enforcement state in Python**

A Claude API user profile records open enforcement actions, which are restrictions or bans that Anthropic has placed on it. This function takes a retrieved profile's JSON, parsed into a dictionary, and produces a status and one line per action:

```python
def summarize(profile: dict):
    status = profile["enforcement_status"]
    if status not in ("banned", "restricted", "unrestricted"):
        status = "restricted"
    lines = []
    for action in profile["enforcement_actions"]:
        ends = action["expires_at"] or "no expiry time"
        lines.append(
            f'{action["id"]}: {action["type"]} since {action["opened_at"]}, '
            f'{ends}, reason: {action["reason"]}'
        )
    return status, lines
```

**The fallback.** `unrestricted` means that no action is open, `banned` means that a ban is, and `restricted` covers any other open action. An unrecognized value should be handled as `restricted`, which the `if` statement does.

**The five fields.** Every item in `enforcement_actions` is an open action with an `id`, a `type` of `restriction` or `ban`, a `reason`, an `opened_at` time, and `expires_at`. That last field may be `null`, which parses to `None`, so the code substitutes text for it.

**If you get a `KeyError`.** Look at the `anthropic-beta` header of the request that fetched the profile. When it has `user-profiles-2026-09-04` or an earlier user profiles beta, the response omits both `enforcement_status` and `enforcement_actions`. The same header makes the `enforcement_status[]` filter on a profile list return a `400`. Remove that beta from the request, rather than defaulting a missing field to `unrestricted` and hiding the problem.